Community connector is the label that an MCP server receives by default when it enters the Claude connector directory. After the author submits the server, Anthropic runs an automatic scan for policy compliance and, in the default case, approves the server under the Community label. Publishing is a separate action that comes after approval, and it is the author who publishes the approved connector.